An online bike shop runs an agent that reads messages from the public and consults a saved returns policy. The owner asks her developer what happens if someone slips instructions into a message and the agent saves them.

That risk is real in Claude Managed Agents. When a memory store (text documents that persist across sessions) is attached as `read_write` and the agent handles untrusted input, prompt injection can poison the memory for future sessions. Reference material such as the returns policy should be attached with `read_only` access, which must be set explicitly because `read_write` is the default:

```json
{"type": "memory_store", "memory_store_id": "memstore_…", "access": "read_only"}
```

Stores themselves can be retrieved, updated, listed, archived or deleted. Archiving makes a store read-only and is one-way, so it cannot be undone when the policy later needs editing.